Someone who wants to use Claude on an Android device gets it as an app from the Play Store. That app is Claude for Android, made by Anthropic and listed under the package ID `com.anthropic.claude`. A device needs Android 8.0 Oreo or a newer version to be supported, and the person needs to be in a supported region for the listing to appear.